Producing the configuration file for Anthropic's `employment-legal` plugin is the last of several steps. Just before it, an escalation table specific to each jurisdiction is built, and before that the handbook and three termination memos are read. Earlier still come questions about states and countries, triggers for hiring and termination review, and severance practice, all preceded by Part 0 on role and integrations. This sequence is defined by the `cold-start-interview` skill in the claude-for-legal repository.